**`claude_data_live_sharing_enabled`**

`claude_data_live_sharing_enabled` identifies a change to the Claude Data live sharing setting in Anthropic's Compliance API. The setting lets a member show an artifact's viewers results from the member's own connection. The update is found in a `ClaudeOrganizationSettingsUpdated` activity returned by `GET /v1/compliance/activities`, and its values are optional booleans or null. A null `previous_value` means the setting had not been set for the organization, so its default applied.

```json
{
  "type": "claude_data_live_sharing_enabled",
  "current_value": false,
  "previous_value": null
}
```